**Worked example: a gateway caches an MCP template list**

A shared gateway sits between several clients and a Model Context Protocol (MCP) server on protocol version 2026-07-28. At 10:00 it forwards a `resources/templates/list` request and receives this `ListResourceTemplatesResult`:

```json
{
  "resultType": "complete",
  "resourceTemplates": [
    {
      "uriTemplate": "file:///{path}",
      "name": "Project Files",
      "title": "📁 Project Files",
      "description": "Access files in the project directory",
      "mimeType": "application/octet-stream",
      "icons": [
        {
          "src": "https://example.com/folder-icon.png",
          "mimeType": "image/png",
          "sizes": ["48x48"]
        }
      ]
    }
  ],
  "nextCursor": "next-page-cursor",
  "ttlMs": 3600000,
  "cacheScope": "public"
}
```

The first question is how long the response lasts. `ttlMs`, which this type and `ReadResourceResult` inherit from `CacheableResult`, is the server's hint for how many milliseconds the response MAY be cached before a re-fetch, and it works like HTTP `Cache-Control` max-age. The value 3600000 equals one hour. A positive value means the result SHOULD be considered fresh for that long after the response was received, so freshness runs until 11:00.

At 10:20 a second client, holding a different access token, asks for the same list. Because `cacheScope` is `"public"`, the response contains no user-specific data, and any client or intermediary, including a shared gateway or caching proxy, MAY cache it and serve it across authorization contexts. The gateway is therefore permitted to answer from its stored copy.

Had the server sent `"ttlMs": 0`, the timing would change. The response SHOULD then be considered stale immediately, and the client MAY re-fetch it every time the result is needed.